An operations intern exported a CSV in which the network column was typed by hand. One row says `tezos`, another says `Ethereum`, and he wonders whether he has to fix the capitalisation before loading the wallets into Tres Finance.

With the tres-wallets-upload skill in the TRES Finance plugin for Claude Code, he does not. Tres identifies networks through an enum called `ParentPlatform`, with values such as ETHEREUM and TEZOS. When a network name from a CSV is lowercase or mixed-case, the skill tells Claude to uppercase it and fuzzy-match it to the nearest valid `ParentPlatform` value.

The change is not made silently. Claude is told to put a warning banner in the upload preview that notes the normalisation and asks the user to confirm it, so the intern sees which names were adjusted before anything is uploaded.